**Worked example: fitting a 3840x2160 screenshot to Claude's image limits**

The quick-reference code in Anthropic's "Best practices for computer and browser use with Claude" (May 13, 2026) stores the API's image limits in two constants. For the Claude 4.6 family, `MAX_LONG_EDGE` is 1568 pixels and `MAX_PIXELS` is 1.15 megapixels. For Claude Opus 4.7 the values are 2576 pixels and 3.75 megapixels. This helper finds the largest size inside both limits that keeps the aspect ratio:

```python
MAX_LONG_EDGE = 1568
MAX_PIXELS = 1_150_000

def compute_max_api_fit(native_w: int, native_h: int) -> tuple[int, int]:
    aspect = native_w / native_h
    h_from_pixels = math.sqrt(MAX_PIXELS / aspect)
    w_from_pixels = h_from_pixels * aspect

    if native_w >= native_h:
        w = min(w_from_pixels, MAX_LONG_EDGE)
        h = w / aspect
    else:
        h = min(h_from_pixels, MAX_LONG_EDGE)
        w = h * aspect

    w = min(w, native_w)
    h = min(h, native_h)
    return int(w), int(h)
```

A 3840x2160 screen has a 16:9 aspect ratio. With the 4.6 constants, the pixel budget gives a height of about 804.3 and a width of about 1429.8. That width is under 1568, so the pixel budget is the binding limit and the function returns 1429x804.

With the Opus 4.7 constants, the budget allows a width of about 2582, which exceeds 2576. The long-edge cap applies and the result is 2576x1449. The last two `min` calls keep the output from ever exceeding the native width or height, and they change nothing here.

Returned clicks must be converted back to the native screen. The article's `scale_coordinates` helper does this with two lines:

```python
screen_x = int(api_x * (screen_w / display_w))
screen_y = int(api_y * (screen_h / display_h))
```

If the 1429x804 image produces a click at (700, 400), the native position is `int(700 * (3840 / 1429))` = 1881 and `int(400 * (2160 / 804))` = 1074.